**How to plan image sizes for a long browsing task**

Screenshots are one of the two ways Claude sees a page through the Claude API's browser use tool (`browser_toolset_20260801`); the other is page structure. Your executor, the code that drives the browser and returns each `tool_result`, owns the size of every image. These steps apply on any supported model, `claude-haiku-5-5` for example.

**1. Resize before returning.** The API does not downscale toolset images. A capture larger than the model's image size limits is not shrunk for you; the request is rejected with `invalid_request_error`.

**2. Count the whole request.** The image total covers the conversation you send, not just the newest result. Screenshots from earlier turns count, and so do images returned for `zoom`.

**3. Plan for the second limit.** With more than 20 images in the request, a stricter per-image limit takes over. An image that exceeds it fails the request. If a task may run that long, size captures for the stricter limit from the first turn.

**4. Recognize the failure.** This error arrives before Claude runs, so the model cannot respond to it or work around it. The fix is in your code.

**5. Rule out the other causes.** The same error type is returned for a malformed toolset entry, for a malformed member `tool_use` or `tool_result` block at any point in the conversation, and for a `model` that doesn't support `browser_toolset_20260801`. Because the API validates every member block in the history, the offending image or block may sit many turns back.